**Q: Half the files in my big Claude project are called things like `doc1.pdf` and `final_v2.pdf`. Surely the names don't matter, only what's inside?**

The names do matter. In a project with retrieval augmented generation (RAG) enabled, clear and descriptive filenames help Claude understand and retrieve the right information more effectively.

Under RAG, Claude doesn't load all project content at once. It uses a project knowledge search tool to find the most relevant material for each question, and well-named files help with that. A name like `garden-redesign-budget.pdf` says what the file holds, while `doc1.pdf` says nothing. RAG activates automatically on paid Claude plans (Pro, Max, Ultra, Team, and Enterprise) when project knowledge approaches or exceeds the context window limit.